A third-party developer naming an extension for the Model Context Protocol must avoid suggesting endorsement by or affiliation with the project through "MCP", "Model Context Protocol" or any confusingly similar mark. Having such a mark appear in an extension's identifier confers no rights to it. As for other terms that extensions use, MCP takes no position on their trademark validity. These points make up the trademark policy of SEP-2133, the extensions proposal dated 2025-01-21 and now in Final status.